Matching by timestamp is how a developer on a fitness coaching app first tries to work out which conversation an Anthropic reviewer opened. It fails, since the time on the event is when the view happened, not when the request was sent.

The event already names the request. In Access Transparency, Anthropic's record of human views in the Compliance API Activity Feed, each `anthropic_access` event has a `resource_details.id` field. Its value is the same message ID, in the form `msg_...`, that the Messages API returns in the `id` field of every response body. The relevant part of an event looks like this:

```json
{
  "resource_details": { "type": "message", "id": "msg_0ExampleExampleExample" }
}
```

The response whose `id` was `msg_0ExampleExampleExample` is the one that was viewed. The app needs to have logged that `id` to look it up.